**Fetching a service account from the shell**

To read a service account (a named non-human identity in a Claude API organization) from a terminal, set one variable to its `svac_...` ID and another to an `org:admin`-scoped OAuth access token, then run:

```bash
curl https://api.anthropic.com/v1/organizations/service_accounts/$SERVICE_ACCOUNT_ID \
    -H 'anthropic-version: 2026-10-21' \
    -H "Authorization: Bearer $ANTHROPIC_API_KEY"
```

The bearer value cannot be an Admin API key, whatever the variable is called. This command is the curl form of the beta Get Service Account endpoint.